**Choosing a skill and giving it a way to run**

Two separate needs arise when Claude uses an Agent Skill, a package of task instructions and files, on the Messages API. The request has to say which skills the execution container offers, and it has to provide code execution, which is how skills run. Neither setting is optional, and both are sent on each request, follow-up turns included. Selection happens in the `skills` list of `container`. Execution comes from the `tools` entry `{"type": "code_execution_20260521", "name": "code_execution"}`.